**I figured deleted chats and deleted remote sessions behave the same way in the Compliance API. Do both just vanish?**

They differ in what stays visible. When a user deletes a chat in claude.ai, Anthropic's Compliance API keeps listing it, with the `deleted_at` field populated. The chat's content, however, is no longer available.

Remote sessions, which run in the cloud, disappear more fully. A deleted remote session is not listed at all, and the messages endpoint returns 404 for it.

In practice, you can spot a user-deleted chat by reading `deleted_at` in the listing, while a deleted remote session has no list entry to inspect. In both cases the content can't be retrieved, so a copy that must outlast deletion has to be exported beforehand.